An older configuration file in a grant-application tracker still names `claude-opus-4-6`. The developer wants funding announcements returned as deadline, amount and sponsor fields, and assumes that a model upgrade has to come first.

No upgrade is needed for this. Structured outputs, the stable Claude Platform feature that makes Claude's response follow a JSON schema sent with the request, are supported on these Opus models:

- `claude-opus-5-6`
- `claude-opus-5-5`
- `claude-opus-5`
- `claude-opus-4-8`
- `claude-opus-4-7`
- `claude-opus-4-6`
- `claude-opus-4-5-20251101`

Since `claude-opus-4-6` appears there, the developer can keep it. In the Anthropic Python SDK, that means calling `client.messages.parse()` with `model="claude-opus-4-6"`, passing a Pydantic class with the three fields as `output_format`, and reading `response.parsed_output`. A later move to `claude-opus-5-6` also stays on a supported model.